A team choosing a model on the Claude API should, for most workloads, try the latest Claude Opus model first and evaluate it, raising the effort level if results are lacking. When those higher-effort evals still miss the requirements, the next step is the model designed for demanding reasoning and long-horizon agentic work. That model is Claude Fable 5.2, and requests identify it as `claude-fable-5-2`.